**Any GUI for Claude Managed Agents? I'd like one for setup and one for debugging afterwards.**

The Claude Console has both. For setup, the Console agent builder is a visual interface in which you create agents, configure them and test them. For looking back at a run, the Console has a session viewer, and it is paired with per-session usage totals. Between the viewer and the totals you can see what an agent did in a session and what it used. In practice, you go to the agent builder while shaping and trying out an agent, and to the session viewer when you want to examine how a particular session went.